An auction house withdraws a painting minutes after its agent began notifying bidders about the lot. The developer's first idea is to post "please stop the notifications" into the conversation and hope for the best.

With async tools in Claude Managed Agents (beta, header `managed-agents-2026-04-01`), such a request is a `user.message` that asks the agent to end one script. It suits cases where only part of the primary thread's work should end, but the agent might not do what it asks. Here the notifications must stop, so the client sends a `user.interrupt` event. On every thread that the interrupt reaches, all open scripts end and their open calls close. The interrupt is broader than the message: any other script open on those threads, such as one that updates lot descriptions, ends too.